**Q: I'm not a lawyer. My understanding is that I still get all of the ai-governance-legal plugin's features, but it won't hand me a verdict. Is that correct?**

Yes. The cold-start-interview skill, which sets up the ai-governance-legal plugin in Anthropic's claude-for-legal repository, has Claude tell non-lawyer users that they can use every feature: research, review, drafting and tracking. What changes is the framing, since outputs come as research for attorney review rather than as verdicts. Instead of "GREEN — sign it," you get "here's what I found and here are the questions to ask before you sign." The skill instructs Claude to give this explanation once during setup and not to repeat it on every output.